Five minutes after fixing a typo in his shop's shipping policy and publishing it, a small-business owner asks Claude Code to confirm the live page. Claude quotes the old wording, typo included. He republishes twice and clears his browser cache, with no change in Claude's answer.

His site may well be correct. Claude Code's WebFetch tool, which Claude uses to read web pages, keeps a copy of each page it fetches and reuses that copy for 15 minutes. Claude had read the policy shortly before the edit, so it was describing the page as it was before the change.

He can wait until the 15 minutes have passed and ask again. If he often checks pages right after editing them, he can set `CLAUDE_CODE_WEBFETCH_CACHE_TTL_MS`, which changes how long WebFetch reuses its copy of a page.